Dozens of recurring agents run at a meal-kit company, and an administrator needs only those made by one recipe planner who resigned. On self-hosted Claude Managed Agents these are scheduled deployments, and the list can be filtered by creator.

1. Look up the planner's subject in the identity provider. It's the `sub` claim, unless `subject_claim` has been set to a different one.
2. Percent-encode the subject and send it in the `created_by_ids[]` query parameter when listing scheduled deployments. A subject of `staff|4821` becomes:

```
created_by_ids[]=staff%7C4821
```

3. Send both betas, `managed-agents-2026-04-01` and `self-hosted-2026-12-01`. Without both, the server lists everyone's deployments.
4. Confirm that every result names the planner as its creator, and only then archive it.

The last check protects colleagues' schedules if a beta was left off the request.